A driving school's lesson bot has run the booking that Claude requested. The developer's draft second request holds only the booking outcome, dropping the student's message and the call itself.

On the Claude Messages API, the follow-up carries the full history so Claude has the context: the original user message, the previous assistant response, then a user message with the `tool_result` block. It repeats `tools` and `tool_choice` too. In the Anthropic Python SDK, `client`, `tools` and `question` come from the first request, `response` is its reply, `tool_use` is the call block in it, and `result` is the booking outcome:

```python
import json

followup = client.messages.create(
    model="claude-opus-5-6",
    max_tokens=1024,
    tools=tools,
    tool_choice={"type": "auto", "disable_parallel_tool_use": True},
    messages=[
        {"role": "user", "content": question},
        {"role": "assistant", "content": response.content},
        {"role": "user", "content": [{
            "type": "tool_result",
            "tool_use_id": tool_use.id,
            "content": json.dumps(result),
        }]},
    ],
)
```